Veterinarians at an animal hospital chain sign in to the appointment system's connector in claude.ai without trouble, but the connector then sits unconnected. Their MCP server and its OAuth authorization server are internal, and Claude reaches the MCP server through a Claude Enterprise MCP tunnel.

A completed browser sign-in followed by no connection usually means that Claude can't reach the token endpoint, the URL where the token exchange takes place after sign-in. The fix is to carry that exchange through the tunnel. The developer adds a route that sends the authorization server's traffic through the tunnel, and with an Owner (Owner or Primary Owner) points the token endpoint, and any registration endpoint, at that route in the Tunnel OAuth configuration. Every member has to connect again once these steps are done, so the developer warns the clinics beforehand.